Whether layout matters is the test that decides a lesson document's format. If the position of elements, the spacing, the font size or the blank space makes a difference, or the printout has to match the layout exactly, the document calls for Design pages on a Design canvas. If its reader is indifferent to exact format and style, a Claude Doc will do. The document's name plays no part, and doubtful cases go to Design pages. This rule comes from Anthropic's `k12-lesson-differentiation` skill.